**With default settings, can I detect a cut-off Claude response by looking for the interruption sentence?**

No, because the default leaves it blank. On models that support progress updates (beta), such as Claude Opus 5.6, a response that stops on `max_tokens`, `stop_sequence` or `model_context_window_exceeded` shortly after a tool call or result can end in a placeholder `thinking` block. Its text depends on thinking `display`:

- `"omitted"` (the default): empty.
- `"summarized"`, or `"updates"` with the `thinking-display-updates-2026-08-18` beta: exactly `This part of the response was interrupted before it finished.`
- `"titles"`: that sentence plus a newline.

The block isn't guaranteed either, and it never appears with Resumable Messages turned on. Check why the response stopped instead of matching the text.